An amateur football league's scheduling app asks Claude for a season of fixtures in a fixed, machine-readable shape. When the connection dies at match 31 of 60, the developer is tempted to keep the first half and ask for the remainder, since that trick already works for the app's prose match reports.

For this request it is the wrong move. The fixtures call uses structured outputs, and a Messages API stream that uses structured outputs or strict tools is the exception to normal recovery. After an interruption, the app must not continue from the fragment. It discards the 31 matches received and sends the same request again.

The match reports can keep their capture-and-resume path: save the content that arrived, send a continuation request that includes it, and stream the rest. The app needs a branch that checks which kind of request failed.